**Pre-flight checklist: the morning you launch a full eval**

Use this list after building an eval for a Claude-powered app and running a pilot (a few inputs, end to end), but before paying for all N cases. Auditing the runner and grader at this point is a matter of minutes, and it finds most wiring bugs while they are still cheap. The Claude API skill includes an audit checklist for the purpose.

1. **Send through something that must pass.** This is the oracle: your reference answers, or an input that cannot reasonably fail. Run it through runner and grader together and expect roughly 100%.
2. **Send through something that must fail.** This is the null: empty output, or one constant answer for every case. Expect roughly 0%.
3. **Write two numbers side by side.** One is the pilot's noise floor, the score movement that appears with no change to the app. The other is the size of the change you hope to see. Look at them together before you spend.
4. **Compute the duration.** Time the pilot from start to finish and scale it by the ratio of cases. Intuition is never the basis for this figure.

```
(pilot wall-clock) × (N cases / M pilot cases)
```

As an illustration, a pilot of 8 cases that took 6 minutes projects to 6 × (120 / 8) = 90 minutes for a 120-case set.

5. **Announce the run and wait for a yes.** One line is enough: the number of cases, the repetitions per case, the model, and the minutes from step 4.